A solar-panel quoting tool's bucket fails **Test setup** with "Anthropic could not assume the verify role", though its roles don't have fixed names like `anthropic-efs-ingest`. For customer-owned storage in Enterprise Frontier Safeguards (EFS, in beta), this case, and that of a bucket that passed before, starts with the deployment itself.

Confirm that the AWS setup completed with the file or values from the Claude Console's **Connect storage** dialog, and that the AWS account ID and region entered there are the ones deployed in. Changing either value means deleting the storage destination and connecting a new one.

A setup file copied from anywhere else can create roles with other names, which the test can't find. If one was used, delete the destination, connect a new one with a new bucket name, and use the dialog's file.